**Following one user turn in an Office agents trace**

To see what happened in a single turn, from the user's prompt through the model calls, tool executions, file uploads, and any context compaction events, an administrator looks at one tree of spans. Every user turn yields such a tree. It arrives at the organization's custom OpenTelemetry collector, which Office agents (Claude's Microsoft Office add-in) support for Claude Enterprise organizations and for direct-provider deployments on Amazon Bedrock, Google Vertex AI, or a gateway. In those direct-provider deployments the tree has no file upload spans.